**`/model claude-fable-5-1` in Claude Code**

The command `/model claude-fable-5-1` switches Claude Code back to Fable 5.1. It became relevant with Claude Code 2.1.321 (November 9, 2026), which moved saved Fable 5.1 model picks to `fable` in the same release that made Claude Fable 5.2 the default Fable model. The timing depended on the plan: Pro and Max users were moved at once, while Team and Enterprise users were moved once their organization allowed it.

```
/model claude-fable-5-1
```